**How do I ban or require a Claude Code plugin across the company?**

*We have one plugin nobody should install and one everybody must keep on. Can developers undo either choice?*

Set `enabledPlugins` in managed settings, where it acts as organization-wide policy. Keys are `plugin-name@marketplace-name`:

```json
{
  "enabledPlugins": {
    "deployment-tools@team-tools": true,
    "experimental-features@personal": false
  }
}
```

A plugin set to `false` in managed settings is blocked from installation at every scope, and Claude Code hides it from the marketplace. A plugin that managed settings enable stays on even when a developer sets it to `false` in `.claude/settings.local.json`, because managed settings override local settings.